Someone who finds that an iOS Home Screen widget made by Claude is consuming usage credits past their plan's limit has two ways to end the spending. They can delete the widget and look under Scheduled for the task that fed it, because deletion doesn't stop a task in a project or one they made themselves. Alternatively, they can switch usage credits off in Settings > Usage. This applies to the widgets beta for Pro, Max, and Ultra subscribers.